A backend developer who usually calls Foundry from scripts is helping a colleague configure per-user sign-in for the Claude Office add-in. Microsoft's documentation gave him one scope address, the add-in's setup shows another, and he wants to know which to enter.

Microsoft's SDK and managed-identity docs use `https://ai.azure.com/.default`. A Foundry resource accepts both that audience and `cognitiveservices.azure.com`, so both are valid for the resource itself. The difference lies in the sign-in flow. The `ai.azure.com` scope belongs to the credential-based SDK flow (`DefaultAzureCredential`, `az login`, service principal), which doesn't use an app-registration delegated permission. The add-in signs each person in through a delegated flow that pairs with the Azure Cognitive Services `user_impersonation` permission. When building the manifest with the `claude-for-msft-365-install` plugin, he should therefore use:

```bash
entra_scope=https://cognitiveservices.azure.com/.default
```